Oneteam, which has a listing in the Claude marketplace, describes itself as "the modern Employee Experience platform to connect, train, and retain the people who represent your brand every day." The description names three jobs for the platform, which are connecting staff, training them and retaining them. The same listing offers a connector that can be added to Claude for working with the Oneteam platform.